**Q: One of our keys came back with no workspace_id in its scope at all. Is that a bug?**

It's expected for a key that has no Workspace. The `scope` field of a Claude API `APIKey` object tells you where the key belongs, and for such a key it is the organization scope:

```json
"scope": {"type": "organization"}
```

Only two kinds of key can have this scope: an Admin API key, or a principal-bound API key, meaning one that acts as a User or Service Account, when it has no Workspace. Check `scope.type` before reading `workspace_id`, since that field belongs to the `"workspace"` scope.